Retiring an audit key that carries `read:org_audit` in favor of one created on admin.claude.com under Centralized Management can involve more than one new key. If the program reads members, invites, or custom roles, every organization needs its own `read:members` key as well. The key that works across the parent organization's organizations gets a different scope set in place of the old scope: `read:rbac_groups`, `read:compliance_org_data`, `read:compliance_user_data`, and `read:compliance_activities`.